**Q: I'm using the meeting's ID from the Zoom SDK as my sync room name. That means people in breakout rooms land in the same sync room as the main meeting, doesn't it?**

No, breakout rooms have a different UUID. The Zoom plugin's Collaborative Apps guide, in Anthropic's knowledge-work-plugins repository, uses the value from `zoomSdk.getMeetingUUID()` as the room identifier for state synchronization because it is the same for all participants in the same meeting or room:

```javascript
const { meetingUUID } = await zoomSdk.getMeetingUUID();
// Same UUID for all participants in the same meeting/room
// Different UUID in breakout rooms
```

Your choice of identifier is the one the guide recommends. For cross-room state sync, it refers readers to a separate Breakout Rooms guide.